**Workflow script times out after 30000ms**

*A workflow in Claude Code died with `Script execution timed out after 30000ms without yielding`. I read that as a 30-second cap on the entire workflow. Is that right?*

Not quite. The error is about one stretch of the workflow's script that runs for 30 seconds without awaiting anything, which is what "without yielding" refers to. The 30000ms figure is those same 30 seconds.

To recover, ask Claude to fix that part of the script:

```text
Fix the part of the workflow script that runs for 30 seconds without awaiting anything.
```

Pointing Claude at the non-awaiting stretch targets the actual cause of the timeout.